`wage-hour-qa` is the wage/hour and employment Q&A skill in the employment-legal plugin of Anthropic's claude-for-legal GitHub repository. It answers for the relevant jurisdiction or jurisdictions only, meaning the state or country that the question concerns. The skill does not give a 50-state survey unless the user asks for one. If a question names no jurisdiction, Claude is told to ask, or to answer for the state with the most employees and note that choice.